A security chief at an aerospace supplier has three gaps: staff phones receiving scam texts, little insight into threats from foreign governments, and no recent test of whether attackers could break in.

The Cybersecurity category of Anthropic's "Powered by Claude" directory, a curated list of businesses that use Claude, includes a company for each. iVerify offers mobile EDR (endpoint detection and response) for iOS and Android, protecting against fileless malware, smishing, malicious apps, ransomware and credential theft. Strider's AI-driven Strategic Intelligence Platform fuses proprietary and customer data to give insight into nation-state risks and competitive threats. Synack's Sara, short for Synack Autonomous Red Agent, enhances its Penetration Testing as a Service (PTaaS) platform by combining autonomous AI with human-in-the-loop analysis for risk-based security validation.